Custom container builds are sitting in a bicycle-parts importer's registry, made so the stack works with the office's forward proxy, yet the deployment still names the stock images. For a Claude Enterprise MCP tunnel on Docker Compose, the switch happens in `.env`. Each image that was built gets an address in the form `<repository>@<digest>`:

```bash
PROXY_IMAGE=<repository>@<digest>
TUNNEL_CLIENT_IMAGE=<repository>@<digest>
```

A built `tunnel-gateway` image, which is the stack's proxy, goes in `PROXY_IMAGE`. A built `tunnel-client` image goes in `TUNNEL_CLIENT_IMAGE`. The developer sets the variable for each image he built.

He runs the stack on two Linux hosts, so he signs in to the company's registry on each one. If the images were built on a release other than the one he verifies for the install, they must be built again on the verified release.